The Pin command under More apps in Outlook affects only the Claude button: it keeps that button on the ribbon and on the action bar. It has no effect on whether the Claude for Outlook pane stays open when you select another email. That job belongs to a separate control, the pin icon at the top of the Claude pane. Using the More apps command therefore does not protect a request that is in progress.